**Q: My app renders on the server. My understanding is that the Zoom UI Toolkit should be loaded only in the browser and torn down when the component goes away. Have I got that right?**

That matches the guidance. For SSR (server-side rendering) frameworks, the UI Toolkit 5-Minute Preflight Runbook in the partner-built Zoom plugin of anthropics/knowledge-work-plugins says to load the toolkit client-side and clean up on unmount, which is when the component holding it is removed from the page. The advice sits in the step "Confirm Framework Constraints." For the cleanup itself, the runbook's lifecycle step says to call `closeSession`/`destroy` on teardown to avoid stale UI state.